To illustrate blog drafts, a marketing studio's agent pulls pictures from a paid stock-photo service. The developer wants the service's key to be usable for that provider alone.

Claude Managed Agents (beta) keeps credentials in vaults, and each environment variable credential has two settings to tighten:

- `injection_location`: restrict it to request headers only. Java and PHP spell it `injectionLocation`; C# and Go use `InjectionLocation`.
- `networking` (`Networking` in C# and Go): set it to `limited`, listing only the hosts the key is for. Here that is the stock-photo API host.

These settings belong to the individual credential, so a second key, such as one for a font service, gets its own host list. Environment variable credentials are not available with self-hosted sandboxes, so this setup requires a cloud environment.